**Q: We hit the Claude API through our own HTTP client. I was told that linking its spans to our OpenTelemetry traces only works with Anthropic's SDK. True?**

That's mistaken. With raw HTTP or any other client, you connect Claude API spans to your trace by injecting the active span's trace context into the request headers. Trace context is the information that identifies the trace and span you are currently in, and it is sent in a header named `traceparent`. In Python, OpenTelemetry's propagator writes it into the `headers` dict that you send with the request:

```python
from opentelemetry.trace.propagation.tracecontext import TraceContextTextMapPropagator

TraceContextTextMapPropagator().inject(headers)  # adds traceparent for the active span
```

Run the injection while the span that you want to link to is active.